**The `image` block of an initial user message**

An `image` block under `items.initial_events.user_message.content` has only one attribute in the `anthropic_beta_deployments` data source of the Anthropic Terraform provider. That attribute is `source`, a read-only nested object that gives the source of the image data. The block is one of the content types of the user message sent to each session immediately after creation.

```text
items.initial_events.user_message.content.image.source  (Attributes)
```